**Max number of images or PDF pages in one Claude API request?**

The cap is 600 images or PDF pages in a single request. It drops to 100 for models that have a 200k-token context window (the context window being the text a model can reference for a response), so check which window size your model has before you batch files. A 300-page PDF, for example, is within the cap of 600 but over the cap of 100. One more ceiling applies: when you send many images or large documents, you might reach the request size limits before you reach the token limit. Having tokens to spare doesn't guarantee that the request is small enough to send.